A test that asserts only "the API returned no error" can pass on a history that is wrong. Consider a harness that prepends a summary but never deletes the messages it covers: the request can go through, the model sees the summary followed by the same content verbatim, and on a model with preserved thinking the thinking in and after the duplicates turns invalid. Dropping those messages is the client's job when it adopts a `compaction` block from Claude API on-demand compaction (beta `compact-2026-09-04`).